**Q: I'm the Admin and my manager said to "delete the old Claude Console org." Anything I should check before I go ahead?**

Check two things about scope. First, confirm which specific Claude Console organization is meant. "The old one" is too vague, so get the exact organization name from your manager before you touch the delete button. Second, make sure every user in that organization has been notified, because deleting a Console organization affects all users within it. A colleague who still relies on it should hear the news from you ahead of time. While you're preparing, also back up any data that's still needed, since the deletion can't be reversed once seven days have passed.